A team lead wants a Claude Code session on a Linux machine that reviews code without running any shell commands. She worries that cutting off the shell will leave Claude unable to find anything, since on macOS, Linux, and WSL Claude normally searches with `find` and `grep` through the Bash tool.

Searching survives. Those platforms drop the Glob tool (files by name pattern) and the Grep tool (file contents) by default, but Claude Code restores both when `Bash` is removed from the session. Three things can remove it: a permissions deny rule, the `--disallowedTools` flag, or `--restricted`. For a single review session she can start with:

```bash
claude --disallowedTools Bash
```

Claude then has Glob and Grep for locating files and matching text, with no shell access.